**Timeline: the deprecation of the advisor in Claude Code**

**Before the announcement.** Anthropic had introduced the advisor in Claude Code as an experimental feature, a way for a task to receive input from a second model.

**December 21, 2026.** An entry titled "The experimental advisor in Claude Code turns off in January" appeared in the Claude changelog with the label "Deprecated". In it, Anthropic gave January 5, 2027 as the date from which the feature would be off, a little over two weeks after the notice.

**January 5, 2027.** On the schedule that Anthropic announced, the advisor turns off starting on this day. The shutoff reaches Claude Code in its CLI, in Claude Desktop, and in VS Code, on the condition that Claude Code is used through Anthropic's own API and apps. Claude Enterprise in AWS Marketplace is the stated exception. A developer running the Claude Code CLI through Anthropic's own API therefore falls within the change, while someone on Claude Enterprise in AWS Marketplace is excepted from it.

**After the advisor is off.** Anthropic's December 21 entry addressed users who still want a stronger model to weigh in on their work. Its guidance was that such a user can ask Claude to use a subagent with that stronger model to get the second opinion.